Covered Models are Claude models that require 30-day data retention. They are listed among the things that Anthropic's legacy zero data retention arrangement (Legacy ZDR) does not cover, unless your organization qualifies to use them with zero data retention. Anthropic sets out the models, and the Legacy ZDR rule for each one, in its model-specific data retention requirements.